**Timing the link between an EFS project and profile**

Once an end customer's Amazon Bedrock project exists and their user profile is approved, an Enterprise Frontier Safeguards (EFS) platform connects the two, and the link request carries a new project-specific token. Its lifetime is about an hour, so the link should be made within that window. The token arrives as `applicationToken` in the output of `aws bedrock start-trusted-access-program-project-application`, where `PROJECT_ID` holds the project's ID:

```bash
aws bedrock start-trusted-access-program-project-application \
  --program-identifier anthropic-efs \
  --project-identifier "$PROJECT_ID" \
  --region us-east-1
```